A thriller novelist's research companion is built on Claude Fable 5.2 (`claude-fable-5-2`). Its developer wrote a wrapper that notices a declined request and sends the whole thing again to a second model, which means a second call to manage.

Server-side refusal fallbacks, a beta Claude API feature, move that retry into the API. If the request includes the `fallbacks` parameter and the model declines on policy grounds, the API re-runs the same request on the fallback model inside the same call. The feature is opt-in: without `fallbacks`, a refused request simply stops. Code for `claude-fable-5-2` should include it by default. In the TypeScript SDK, call `client.beta.messages.create` with `betas: ["server-side-fallback-2026-07-01"]` and `fallbacks: [{ model: "claude-opus-4-8" }]`.

The Batches API rejects the parameter. It is unavailable on Amazon Bedrock, Vertex AI and Microsoft Foundry, and it isn't listed for Claude Platform on AWS.